**Models are supported; what else is missing?**

A team has confirmed that its Claude Managed Agents (beta) agent, and every predefined agent listed for subagents or workflows, runs on a supported model. Two items remain on its list. First, the SDK or the CLI that the team uses should be updated to its latest version. Second, an agent environment has to exist for the session. With those in place, the team has what it needs to run a session with async tools, where the agent works on during tool calls.